# Which Claude Tag switch to use on the Team plan: a decision guide

Claude Tag is Claude running in Slack, where people reach it by mentioning `@Claude`. A Team plan admin who wants less of it should first decide how far the shutdown needs to reach.

**Silence every channel but keep direct messages.** Turn off **Respond in channels**, at the top of the **General** tab under **Claude's access > Channels > Slack**. While it is off, an @-mention in any channel gets the reply "Claude is disabled in this channel". Members who have connected a Claude account can still use one-to-one direct messages.

**Stop direct messages from connected members.** Go to `claude.ai/admin-settings/claude-tag`, click **Edit** on the **Direct messages** row, and turn off **Allow direct messages**. Direct messages from members who haven't connected an account are stopped through a separate procedure.

**Stop Claude across the whole organization.** Turn off **Enable Claude Tag in Slack**, the switch at the top of `claude.ai/admin-settings/claude-tag`. It reaches further than **Respond in channels**, because direct messages go off along with the channels.

**Keep Claude out of a few channels only.** **Respond in channels** has no per-channel setting, so it can't do this. Add blocked channel patterns for those channels.

| Goal | Control |
| :- | :- |
| Channels off, direct messages on | **Respond in channels** |
| Connected members' direct messages off | **Allow direct messages** |
| Channels and direct messages off | **Enable Claude Tag in Slack** |
| Specific channels excluded | Blocked channel patterns |

The single **Respond in channels** switch belongs to the Team plan. Enterprise organizations, and Team organizations whose Slack configuration can't be expressed as one on-or-off choice, see **Respond in all channels** in its place, along with an enable switch on each workspace and channel page.